**Where the gains are largest, and where the savings are**

The biggest improvements of Claude Fable 5.1 over Claude Fable 5 come at the higher effort settings, although gains show up at every level. A workload that doesn't need that extra capability can aim for lower cost instead, provided evals confirm that quality holds after reducing effort. Two levels are candidates for such a reduction: `low`, and the level at which results roughly match Claude Fable 5 for less, `medium`.